Open file handles cannot go straight into a Claude Files API upload from PHP. If a script calls `fopen()` and hands the result directly to the upload method, PHP throws a `TypeError`, because the Anthropic PHP SDK types that argument as either a string or a `FileParam` object. The remedy on SDK 0.43.0 and later (no beta header) is to convert the handle with `FileParam::fromResource()` from the `Anthropic\Core` namespace before it reaches `file:` in `$client->files->upload()`.

```php
use Anthropic\Core\FileParam;

$param = FileParam::fromResource(fopen('inventory.txt', 'r'), contentType: 'text/plain');
$file = $client->files->upload(file: $param);
```